**Nightly reports and front-desk staff share one agent**

A chain of gyms uses one membership agent on a self-hosted Claude Managed Agents server. Staff start sessions through single sign-on during the day, and a scheduled script starts them at night with the server API key. The developer maintains a hand-made table of session IDs to remember which is which when issuing gateway tokens.

The table is unnecessary. With the `oauth_exchange` credential supplier, each request to the assertion callback, the endpoint that signs statements for gateway tokens, carries `principal`: the caller that created the session.

Sessions from the nightly script arrive with this value:

```json
{"issuer": "cma", "subject": "server"}
```

For a single sign-on caller, `issuer` holds that caller's `issuer_url` and `subject` holds the caller's subject:

```json
{"issuer": "https://login.example.com/oauth2/default", "subject": "00u1a2b3c4d5e6f7g8h9"}
```

The callback can branch on these two fields and sign a suitable assertion for each kind of caller.